**Thinking's footprint on context and cache**

Thinking is the Claude Platform feature in which Claude reasons through a problem before answering, and it touches two resources. First, the reasoning counts against the context window. Second, requests that use thinking have things that invalidate the prompt cache. One caching rule is enforced with a 400 error: a thinking block can't carry `cache_control`.

```text
messages.{i}.content.{j}.thinking.cache_control: Extra inputs are not permitted
```

The breakpoint belongs on a later block, and the thinking ahead of it is cached along with it.